**I'm brand new to this and just want a short voiceover. How do I get Claude to read my script aloud with Speko?**

Connect the Speko plugin from the Claude marketplace, then paste your script into the conversation and choose a voice. Speko's listing says there are 100+ voices to pick from, and you get the audio file back. For a first try, the listing suggests typing "Narrate this paragraph in a calm voice." A longer version among its first prompts asks for the file explicitly: "Narrate this paragraph in a calm voice and send me the audio file."